An accelerator's program manager keeps hearing about promising teams only after others have already found them. She is comparing research add-ons for Claude and wants to know how each vendor describes its purpose.

Harmonic's listing in the Claude marketplace on claude.com calls Harmonic "an AI-powered research agent built into your workflow." The same sentence makes three claims about results: "Discover startups earlier, research them faster, and act with confidence." The first of these speaks to her problem of arriving late. These are Harmonic's own statements about its product, and she records them that way in her comparison. The listing supports them with a description of what Harmonic does: natural-language company search, company profiles with funding, location, founders and network connections, lists of companies and people, and access to a team's saved searches and network mapping.